**Five console steps for swapping a CMEK key's policy**

Limiting an existing Anthropic customer-managed encryption key (CMEK) to certain Claude workspaces means replacing its policy in AWS. The replacement happens in the AWS KMS console at https://console.aws.amazon.com/kms:

1. Open the key and select its **Key policy** tab.
2. Click **Switch to policy view** if that option is displayed.
3. Click **Edit**.
4. Put the new key policy in place of the current JSON.
5. Finish with **Save changes**.